**Picking up plugin edits in a custom interface**

Hana is developing a plugin for her team's agent application. After each edit she shuts the application down and starts it again, only to see whether her new command appears in the menu.

The Claude Agent SDK for TypeScript offers a method for this loop. Version 0.2.85 added `reloadPlugins()`, which reloads plugins and gives the caller refreshed commands, agents and MCP (Model Context Protocol) server status.

Hana can wire a "refresh" button in the application to `reloadPlugins()`. The response serves the interface as well: the refreshed commands repopulate the command menu, the refreshed agents update the agent picker, and the MCP server status shows the state of each server after the reload. The application needs version 0.2.85 or later of the TypeScript SDK.